The backend of a homework-digest tool needs its Claude agent's ID to start a session, but the developer closed the terminal that printed it.

Because the agent was created with `ant apply` (`ant` CLI 1.30.0 or later), the ID is in `claude-lock.json`, the lockfile that the command writes:

```json
{
  "version": 1,
  "origin": {
    "base_url": "https://api.anthropic.com",
    "organization_id": "1b0c2a4d-6c1f-4f0e-9a57-2e8d1c3b4a5f",
    "workspace_id": "wrkspc_01JwQvzr7rXLA5AGx3HKfFUJ"
  },
  "resources": {
    "./agents/summarizer.md": {
      "kind": "agent",
      "id": "agent_011CYm1BLqPXpQRk5khsSXrs",
      "version": "1",
      "hash": "d23251c8d99b3613a64f3f8d87f5fad4",
      "stamp": "1"
    }
  }
}
```

Three keys sit at the top level. `version` comes first, and `origin` says where the resources live through `base_url`, `organization_id` and `workspace_id`. The `resources` map is keyed by file path, and each entry holds `kind`, `id`, `version`, `hash` and `stamp`. The developer looks up the agent's path and copies the `agent_...` value from `id`.